**`error.details.error_code` on Create Environment**

In the Claude API, `error.details.error_code` is the field in an error response body that carries the endpoint-specific code when a call to the beta Create Environment endpoint (`POST /v1/environments`) fails. Three such codes are defined for this endpoint: `claude_code_key_creator_not_member` and `organization_on_hold`, both with HTTP status 400, and `environment_create_disabled`, with HTTP status 403. These codes are additional to the general HTTP errors, which any Claude API method, Create Environment included, can return.